**Q: I'd like a script to fetch our organization's IP allowlist so I don't have to check it by hand. Will the admin key from the Claude Console work for that?**

Yes. A Console Admin API key, the credential starting with `sk-ant-admin01-` that manages the Claude Console organization it was created in, can read the IP allowlist. It does this through Admin API endpoints, and those endpoints are in beta, so note that status when you build on them. You don't have to request a special scope on the key for this, since Console Admin API keys come with no scopes to select.